# Worked example: removing Claude for Android while on a paid plan

Priya installed Claude for Android, Anthropic's Claude app for Android devices, from the Play Store. She has an active Pro subscription, and she has decided both to remove the app and to end the subscription. Those are two separate jobs.

**Job 1: remove the app**

Priya finds the Claude app on her screen and holds down on it until the menu options appear. She clicks "App Info." A further series of options opens, and she selects "Uninstall." The app is now off her device.

**What that did not do**

Her Pro subscription is still active. Uninstalling Claude for Android does not automatically cancel an active paid subscription. If Priya stopped here, she would have no app on the phone and would still hold the paid plan.

**Job 2: cancel the subscription**

To end the plan, Priya follows the instructions titled "Cancel your Pro, Max, or Ultra subscription on Claude for Android," found at https://support.claude.com/en/articles/8325617-cancel-your-pro-or-max-subscription#h_916bc20742.

**A variation**

Suppose Priya had a Max or Ultra subscription in place of Pro. The outcome would match: selecting "Uninstall" removes the app, and the subscription continues until she cancels it separately with those same instructions.